**`fallback_check` in `metadata.user_id`**

`fallback_check` is a key that Claude Code adds to the JSON string in the `metadata.user_id` request field, in this form:

```
"fallback_check":1
```

It appears on some of Claude Code's own classifier requests, the ones that check an action, when auto mode's server-side checks don't reach a session. An LLM gateway shouldn't reject a request because it has this key. After some rejections, Claude Code denies the action that the request was checking.